**Guides versus lookups: matching a question about Claude on Google Cloud to its answer**

Developers who use Claude through a Google Cloud project tend to ask two kinds of question. One kind is procedural: "What do I do first?" The other is a lookup: "Which roles exist?" Both answers depend on the offering. In Claude Models on Google Cloud (Anthropic managed), Anthropic operates the Claude API. In Claude Models on Google Cloud (Google managed), Google operates Claude models as part of Google Cloud's Agent Platform.

*Procedural questions.* The first action is not the same on both sides. A team on Anthropic managed sets up its account before anything else; that offering involves a new Anthropic organization for the project. A team on Google managed, which involves no Anthropic organization, starts by installing an SDK. Each route continues to a first request. For the Google managed route, the instructions for SDK installation and for that first call are at https://platform.claude.com/docs/en/build-with-claude/claude-models-on-google-cloud/google-managed.

*Lookup questions.* Each offering grants access through its own IAM roles, and the grants are made separately. Anthropic managed has an IAM reference in which you can look up permissions, look up roles, and look up audit log types. Its address is https://platform.claude.com/docs/en/api/claude-models-on-google-cloud-anthropic-managed-iam-permissions. The name mentions only IAM permissions, so it is easy to miss that audit log types are found there too.

*Applying the distinction.* A C# developer whose code uses `AnthropicVertexClient` is on Google managed. That developer follows the Google managed guide and gets access through Agent Platform IAM roles. A colleague whose C# code uses `AnthropicGoogleCloudClient` is on Anthropic managed. When that colleague wants the offering's audit log types, the IAM reference above has them next to the permissions and roles.